Users of Claude Desktop, Claude Code and all other MCP hosts lose access to a server that accepts only Anthropic's IP ranges, because those clients connect from the user's own machine. Unless the server is deliberately meant for claude.ai alone, the ranges should sort traffic into rate-limit tiers instead of deciding who gets in. Under the heading "Hard-allowlisting Anthropic IPs is a product decision", `abuse-protection.md` in the `build-mcp-app` skill of Anthropic's `mcp-server-dev` plugin gives this advice.